A platform engineer at a robotics company runs a pool of self-hosted machines and wants Claude's sessions from the firmware team's Slack channel to run there.

Where sessions run is controlled by `environment_id` in the Claude Tag API, which is in beta and open to Claude Enterprise organizations only. Despite its name, the setting accepts two kinds of ID: an active environment, whose ID has the `env_` prefix, or a self-hosted runner pool, whose ID has the `ccpool_` prefix. The engineer puts the pool's `ccpool_` ID in `environment_id` inside the `settings` object of Update Slack Channel. A restricted pool follows separate rules.

The nearest level's value applies, checked from the channel to its workspace to the organization's Slack defaults. Setting it on the workspace would cover channels that store no value. With no level setting it, `environment_id` is `null`.